Better matches between Claude's search queries and the tools in a library can be pursued along two routes. One route swaps the embedding model for a different or larger one. The other adds keyword matching alongside the semantic matching. The Claude Cookbook recipe "Tool search with embeddings" (November 24, 2025) suggests both for embedding-based tool search, citing `all-mpnet-base-v2` as a larger model to try and calling the combination of semantic and BM25 keyword matching hybrid search.